**Session state after `user.interrupt`**

`user.interrupt` cuts off the model response in a Claude Managed Agents (beta) session immediately and normally leaves the session `idle`, ready to resume on your next message. There is one exception to that state: a workflow run can keep the session `running`, and the interrupt ends no workflow run. A tool call that is already executing can complete first. Actions the agent took earlier stay in effect, and data it already sent is not recalled.